# Runbook: launching a Claude Platform workspace with its own bucket and its own key

**Goal:** a new workspace that uses customer-owned storage (a bucket you own) and a customer-managed key (CMEK), the key from your key management service that Anthropic uses to encrypt your data.

**Operator:** an Organization Admin, the role required to attach keys. The organization must already have access to customer-managed keys.

1. **Hold back traffic.** Keep requests away from the workspace until the key is attached. A workspace that is already serving traffic can wait up to a day for the key to take effect.
2. **Create the customer-managed key** in AWS KMS, Google Cloud KMS, or Azure Key Vault, and register it with Anthropic by following the guide for that service.
3. **Keep it distinct from the bucket's key.** The bucket has a key of its own, created with the bucket and roles, which encrypts the bucket. The same key must not serve both purposes.
4. **Connect the storage destination** to the organization under **Storage destinations**. This comes before attaching the key.
5. **Open the Data retention page** in the Claude Console at `https://platform.claude.com/data-controls/retention` and pick the workspace at the top.
6. **Choose the customer-managed key** under **Encryption key** and save. This attachment is permanent.
7. **Repeat steps 5 and 6** for any further workspace that will use the key, since attachment happens workspace by workspace.

**Variation:** for a workspace on Anthropic-managed storage, skip steps 3 and 4. Once the key is saved, there is nothing more to do.